Cache misses on nearly every request puzzled the author of a literature-review agent. The agent, on the Claude API, searches for papers, screens them and then writes, and its client code tidied the older results slightly before each call. The chosen model does not run the preserved-thinking check.

On such a model, client-side pruning works: bulky tool results can be collapsed to one-line extracts when a work phase completes. The timing is what went wrong. A history that changes every turn produces a new cache miss every turn.

The author should prune only at natural boundaries, after searching and again after screening, and keep the message array byte-identical between those points. Each prune then costs one cold cache miss. Before switching models, check Anthropic's Preserved thinking page, because on models that run the check this rewrite invalidates every later thinking block.